**Q: We've got services pinned to Claude Opus 4.6, Opus 4.8 and Opus 5 (long story). Do I have to track separate rate cards for each?**

One rate card covers all three. Claude Opus 5, Claude Opus 4.8, Claude Opus 4.7, Claude Opus 4.6 and Claude Opus 4.5 are listed at identical prices per million tokens (MTok): $5 for base input, $6.25 for writes to the 5-minute prompt cache, $10 for writes to the 1-hour prompt cache, $0.50 for cache hits and refreshes, and $25 for output.

Matching rates can still yield different bills. Claude 4.7 and later models use a newer tokenizer that produces approximately 30% more tokens for the same text, with the exact increase depending on content and workload shape.